An engineer at a game studio inherits a claude.ai connection to the studio's build-status MCP server. Someone set it up months ago, and he doesn't know whether it comes from an early trial or the current release. He plans to redeploy it with Docker Compose.

In Claude Enterprise, this connection is an MCP tunnel, and the tunnel's page in claude.ai shows whether it dates from the research preview. Any one of these signs identifies a research preview tunnel:

* The page shows a **Beta** badge.
* The page shows **Beta token**.
* The page has no **Connect tokens** section.

If one of them appears, he should read the guide called Upgrading from research preview first, before he follows the Docker Compose setup steps.